The Fable model family gained support in Claude Desktop third-party (3P) deployments with v1.11847.5, released on 2026-06-09. Mythos was added in the same release, but with a condition attached: it was supported where the organization had access to it. No such condition was attached to Fable support in that release.